Once an organization has finished setting up an MCP tunnel for Claude Enterprise, one credential should be revoked, and the choice of Helm or Docker Compose for the install doesn't change that. Paired with a connect token (the credential that authenticates the tunnel client's outbound connection), it would let an attacker add a certificate authority of their own and run a proxy that Anthropic trusts. The credential to revoke is the setup token.